**Dynamic workflows are opt-in on self-hosted Claude Managed Agents, right? We're moving from 0.18.0 to 0.20.0 and weren't planning to touch them.**

They are on by default in 0.20.0, so leaving the setting alone leaves them enabled. That matters for rollback. Once the first workflow run has happened, restoring a backup is the only way back, and the restore loses whatever was written after the backup.

Set `workflows.enabled` to `false` before the maintenance window and keep it there until you're sure that you'll stay on 0.20.0. Server settings go under `server.config` in the server values file on Kubernetes, or in `compose.config.yaml` on Docker Compose. Edit only the new release's files, because the old release doesn't start with a setting that it doesn't support.